Whether a plugin marketplace can take uploads depends on where its Plugins originate. One synchronized from the Git repository its owner connected accepts no uploads and is marked `github`, `gitlab` or `public_git`. One whose Plugins are uploaded is marked `manual`. Values not yet named by the API are passed through as stored. The Anthropic Terraform provider reports this origin in the read-only `source` attribute of each item in the `anthropic_beta_plugin_marketplaces` data source.